**Q: The Claude usage report tracks web search, so where is code execution? I've been looking through it and see nothing.**

You won't find it in that report. The usage endpoint of the legacy Usage and Cost API, `/v1/organizations/usage_report/messages`, doesn't include code execution. It shows up as a cost in the other endpoint, `/v1/organizations/cost_report`, under the description `Code Execution Usage`.

From a Claude Console organization, group the cost report by description and look for that value:

```bash
curl "https://api.anthropic.com/v1/organizations/cost_report?\
starting_at=2025-01-01T00:00:00Z&\
ending_at=2025-01-31T00:00:00Z&\
group_by[]=description" \
  -H "anthropic-version: 2026-10-21" \
  -H "x-api-key: $ANTHROPIC_ADMIN_KEY"
```

The key must be an Admin API credential. Amounts are USD decimal strings in cents, aggregated by day.